**Seeing which entries clash with a Bundle's repository access (Claude Tag API, beta)**

Two 400 errors in the beta Claude Tag organization API cover access-level clashes. One arises when an added entry of `repositories` would raise read-only access that the Bundle grants and the request leaves `read_only_repositories` out. The other arises when an added entry of `read_only_repositories` names a repository the Bundle grants write access to and the request leaves `repositories` out. Either way, the details echo the affected entries unchanged, in request order, in a string array named `repositories`. The objects are `BetaRepositoryReadOnlyErrorDetails` (`repository_read_only`) and `BetaRepositoryWritableErrorDetails` (`repository_writable`), respectively.

```
repositories: array of string
```